**`inspection-to-capa` and tied root causes**

At step 5, the `inspection-to-capa` skill in Anthropic's Claude for Manufacturing plugin has Claude propose ranked candidate causal chains, with supporting and contradicting evidence attached. When two candidates are supported equally, the skill tells Claude to present both. In the skill's words, "A stated tie is a real finding, and it names the test that would settle it."